**Q: We're about to upgrade our Flutter app's Zoom Video SDK. Is there a checklist of what to verify?**

Yes. The partner-built Zoom plugin in anthropics/knowledge-work-plugins has a Version Drift page for the Flutter Video SDK, which notes that the Flutter wrapper, native SDKs and docs can drift independently. Its upgrade checklist has five steps:

1. Compare the wrapper's version metadata and changelog with the actual package content.
2. Re-validate API enum names and helper method signatures.
3. Re-test the lifecycle: init -> join -> media -> leave -> cleanup.
4. Re-check event constants and error handling mappings.
5. Re-run smoke tests for chat, share, recording and transcription, if the app uses them.

Only the fifth step carries a condition, since it depends on which of those features the app uses.